**Letting the people who tune the filter work unfiltered**

Two engineers at a 3D-printing service keep tripping the company's own prompt filter while drafting test material. On Claude Enterprise, Inference hooks send prompts to an AI security server for a verdict, and a role exclusion takes chosen members out.

Under **Who is inspected**, turn on **Limit by role** and pick a role in the selector reading **Select roles to exclude**. It offers only custom roles your organization created, never the built-in ones. Follow **Manage roles** to the roles admin page to assign that role. Changing exclusions requires identity management permission.

The exemption covers interactive sessions, and only for members set to **Custom roles**. It also reaches uploads: with **Check files** (beta) on, those engineers get no file check, and the organization's file size limit doesn't apply to them.